**What exactly is ChatAndBuild, and would I need to know how to program to use it?**

ChatAndBuild is an AI-powered no-code app development platform, and programming knowledge isn't required. "No-code" here means that people describe what they want in natural language, and the platform helps turn that description into a sophisticated AI application. Anthropic's customer case study on the company presents it as a tool for everyday people, with users ranging from PE teachers to entrepreneurs, all of whom can build AI products without any coding experience. ChatAndBuild uses Claude to generate the code behind those applications.